**Decision guide: what to do next in the math-olympiad workflow**

These rules come from the math-olympiad skill in anthropics/claude-plugins-official, which has up to 5 verifier agents vote HOLDS or HOLE FOUND on a competition proof.

**Should another verifier be launched?** The skill's "pigeonhole early exit" stops once the vote is decided.

| Tally so far | Action |
| --- | --- |
| 2 HOLE FOUND | Stop, because the proof is refuted. |
| 4 HOLDS | Stop, because the proof is confirmed. |
| 2 HOLDS + 1 HOLE after 3 verifiers | Launch 2 more. |
| 3 HOLDS + 0 HOLE after 3 verifiers | Launch 1 more. |

**One case of a split proof resists.** Before grinding, look for a route that removes the split. The hard case's hypothesis often says something strong about an overlooked intermediate object, and a split-free proof is shorter and more general. Check what the hypothesis implies about the function f at other inputs, whether another pair (a,b) can go into the governing equation, and whether too much is being proved, since a cleaner contradiction needs less machinery. In the skill's example of proving f(n) ≤ cn, split on a prime p dividing f(n), one branch fell to index arguments in (ℤ/p^e)* and the other held out. Feeding "p | f(n)" into the governing equation yields f(p) = p, and a three-line Fermat+Dirichlet argument then kills both branches.

**Pattern #40 fired on a one-line proof that looks too clean.** Give the reviser agent the Adversarial Brief from §7 of `references/adversarial_prompts.md`. It presents a 2×2 counterexample to the general lemma, so the reviser must find what is special about this case or where the proof breaks, and cannot reply "looks fine."